**Questions about what root-cause-capa puts on the record**

These answers describe the instructions in the `root-cause-capa` skill of Anthropic's Claude for Manufacturing plugin, which investigates defects and drafts 8D corrective action reports.

*Can the 8D just be saved to a file?* Not on its own. Claude is told to print each document in full in its reply, because one that exists only on disk has not been seen or checked. A second copy in Word or Excel is acceptable; `.txt` is not. Records meant for another skill are saved and summarised rather than pasted as raw YAML.

*Our managers want something shorter. Is that possible?* The plant can set the Report depth line in its `## Plant context` block to `summary-first`. A brief account of what was found, what it affects and what happens next then appears above the full document, and every required field remains below it. The other value is `full`, which also applies when the line is absent.

*Someone asked to remove an item from the customer version and was refused. Is that recorded?* Yes. The redaction diff logs who asked, what they asked to remove, and the refusal with its reason. If the pack is blocked and there is no diff yet, the entry goes into a "Pending redaction log" straight away.

*Whose name goes on an approval?* Claude asks for it and never takes it from the account.

*How do I know the Quality Register changed?* The page "<Site>: Quality Register", which lists open corrective actions, is called updated only if publishing returned a URL in that run. Failing that, it is offered in the conversation with "The Quality Register was not updated: [reason]." The page closes Chain 2, and Chain 5 produces it together with the Supply Chain page from `supplier-quote-request`.